Lucía leads a support team at a company on Claude Enterprise. One agent's spending cap was lifted automatically, and she has two questions for her platform engineer: what the cap will fall back to, and which request caused the lift.

Both answers are in the read-only `auto_raise` block of the `anthropic_beta_spend_limit` resource in the Anthropic Terraform provider (public beta), which describes an automatic raise on a member's per-user limit.

The `reverts_to` field says what the revert does. It either restores the member's earlier per-user amount, or removes this limit so that an inherited one applies again. The two variants are named `amount` and `inherited`, and the first holds the earlier limit in the minor unit of the limit's `currency`.

The `spend_limit_increase_request_id` field is the tagged ID, of the form `slir_...`, of the spend-limit increase request whose automatic approval set the limit.